With three issues in her criminal defense memo and research prompts scattered through each, Dana worries she will miss one during her afternoon in the library.

The memo skill of the legal-clinic plugin, in Anthropic's claude-for-legal repository, collects them for her. Each issue's Rule part contains `RESEARCH NEEDED` blocks, which state the law the student still has to find. The output's Research gaps summary pulls every one of those blocks out into a single list. The skill gives the purpose as letting the student work through the gaps systematically and run `/research-start`, the command the skill points to for a research roadmap, on each of them. Dana can go to the summary, take the first gap, run `/research-start` on it, and continue down the list until every item has been researched.